**New here: after grading ends, will the agent remember what it built if I ask follow-up questions?**

I had a Claude Managed Agents session produce a valuation spreadsheet against a rubric. Now I want to ask about its assumptions. Do I open another session and explain everything again?

**Answer:** Keep the same session. Once the final evaluation of an outcome (a goal that a grader scores against your rubric) is complete, you have two ways forward: continue the session as a conversational one, or start a new outcome. In both cases the session retains the history of the prior outcome, so your questions about the spreadsheet come with that earlier work in the session. Outcomes are in beta, with the `managed-agents-2026-04-01` header.